A developer who supports a bank's deal team is asked what actually happens when an analyst requests a list of possible acquirers from Claude. He wants to know where the work is directed before he recommends the tool to colleagues.

He opens `plugins/vertical-plugins/investment-banking/commands/buyer-list.md` in Anthropic's GitHub repository anthropics/financial-services. This file defines the `/buyer-list` command of the Investment Banking plugin, and its main instruction is one line:

```
Load the `buyer-list` skill and build a universe of potential strategic and financial acquirers.
```

The command therefore points Claude to a skill of the same name. Claude is told to load the `buyer-list` skill and use it to build the universe of potential acquirers, both strategic and financial. The plugin's README lists that skill under Deal Materials, with the description "Strategic and financial buyer universe."